The name `retrieveMetadata` belongs to the TypeScript SDK method that reads details about one file in the Claude API's Files API. Its argument is the file ID string, and the awaited result has `filename`, the file's name, and `size_bytes`, its size in bytes. The method hangs off `client.files`, needs SDK 0.119.0 or later, and takes no beta header.

```typescript
const meta = await client.files.retrieveMetadata("file_011CNha8iCJcU1wXNR6q4V8w");
console.log(meta.filename, meta.size_bytes);
```